Priya manages an engineering group and keeps two sets of numbers: what her developers spend on Claude Code, and how many tickets they close in Linear, the team's project management tool. Every review meeting she wants to see them side by side, and she is tired of stitching them together by hand.

The Claude Code ROI guide, `claude_code_roi_full.md` by Kashyap Coimbatore Murali in the GitHub repository anthropics/claude-code-monitoring-guide, covers this under the heading "Brownie Points: Automated Reporting." The idea is to ask Claude to generate reports that combine Claude Code telemetry data (usage metrics such as cost and session counts) with project management metrics. Linear supplies the project side. In practice, Priya connects Claude Code to Linear's MCP server, then gives Claude a prompt that includes her Claude Code metrics and asks it to analyze team velocity alongside them.